**Surely the Sessions list is the only way into the session viewer?**

There are two other entry points for a Claude Managed Agents (beta) session.

The first is the `ant` CLI:

```
ant beta:sessions connect
```

That command can open the same Claude Console session viewer from the command line, or follow the session right in your terminal.

The second is a direct link to one event. Take the session's URL and add a query string with the event's ID:

```
?event={event_id}
```

The session then opens at that specific event, which suits a bug ticket or a chat message pointing at one step. Whichever way someone arrives at the Console viewer, it remains accessible only to Developers and Admins.